**Q: I'm building a Claude Code mod and want its pane to take over the whole terminal and accept typing right away. Is that possible?**

Both parts became possible in Claude Code 2.1.334, released December 1, 2026, which added two options for mods. The first is `placement: "full"`, which lets a mod's pane fill the terminal in fullscreen mode until the user presses Esc. The second is `autoFocus` on `Client`, which has the pane's `Client` take keys from the start. Together they give you a pane that occupies the terminal and receives keyboard input as soon as it opens. The fill behavior was described for fullscreen mode, and Esc is the key that ends it.